**Can I click on issue numbers that Claude mentions in Claude Code?**

*Claude keeps referring to issues in its replies, and I keep copying them into my browser by hand. Is there a shortcut?*

Yes. In an interactive Claude Code session, an issue that Claude writes in the form `owner/repo#123` is a clickable reference, and clicking it opens the issue. This depends on your terminal supporting hyperlinks. When Claude Code doesn't detect that support, setting `FORCE_HYPERLINK` to `1` turns the links on.

Some references still stay plain text: a bare `#123`, anything inside a code span or code block, references in replies longer than about 1,000 lines or 100,000 characters, and all references when your git remote is on bitbucket.org, codeberg.org, or gitea.com.